Waiting on the per-directory CLAUDE.md lookup used to hold up the first turn in some Claude Code sessions. Release 2.1.277 ended that wait as a start-up improvement for SDK use and for headless use with `-p`. A separate removal in that release concerns the background Haiku auto-title request, which was dropped from `claude -p` runs on the condition that they are launched outside an SDK or IDE.